**Setting limits on a group label field**

Aisha designs internal forms for a media company. She is adding a text box in which office managers type a new label for a permission group in their Claude Enterprise organization, and she needs to know what the box should accept.

The form calls the Claude API's beta Update RBAC Group endpoint, `POST /v1/organizations/rbac_groups/{rbac_group_id}`, which renames an RBAC (role-based access control) Group. Its body has a single parameter, `name`, typed as an optional string or null. As a string, it must be 1 to 255 characters long (minLength 1, maxLength 255).

So Aisha blocks empty submissions, caps the box at 255 characters, and sends:

```json
{
  "name": "Engineering"
}
```

She also disables the box for groups with source type `"scim"`, which an identity provider provisioned and the API cannot modify. The RBAC Groups API serves Claude Enterprise organizations only.